Two roommates are trimming monthly expenses. Sam pays for Claude Pro and signed up on an iPhone, while Adaeze has Claude Max and signed up on her Android phone. Neither remembers where the billing actually lives.

It depends on the app used to subscribe. For a Pro, Max, or Ultra plan started through Claude for iOS, the subscription and payment are handled directly on the iOS device. For one started through Claude for Android, they are handled directly on the Android device. Sam therefore goes to "Billing" from the side menu's gear or initials in Claude for iOS and selects "Manage subscription." Adaeze reaches "Billing" the same way in Claude for Android, taps "Manage subscriptions," and follows the prompts in Google Play. Each should cancel at least 24 hours before the next billing date to avoid another charge.